Sandstone, a system for legal departments, says in its Claude marketplace listing that it gives legal teams a head start on incoming work. When a request comes in from Slack, Teams, email or anywhere else the business works, the team "starts with full context instead of from scratch." The product links requests with the documents, companies and people tied to legal work.